Agents at a real-estate brokerage are supposed to mark their Claude chats with a listing code, yet the spend report's listing column is blank from top to bottom.

When every row lacks a chat or session tag value, three checks apply. These values appear under `tags.claude_apps` in the Usage and Cost Analytics API's reports by project and project tag (beta, header `analytics-usage-cost-2026-08-24`).

1. The request must group by `tags.claude_apps[<key>]`, with the tag's key in place of `<key>`.
2. The code must read the value from `claude_apps` using the tag key as it's stored, which is the spelling that rows show.
3. The tag must be allowed on chats and sessions.

After these pass, a share of rows can still be `null`. That is expected even for a required tag, and it includes usage from every incognito chat.